Who clicks import is the only difference between refreshing a product catalog from a CSV export and doing it through a Shopify or Wix connection: with a CSV file, the store owner does. Products are scored the same way, ordered by revenue the same way, and reviewed in the same batches. Anthropic's small-business plugin specifies this in the catalog refresh reference of its seo-ai-visibility skill, which covers bulk rewrites of store listings.